A franchise network's menu-translation service shares one Claude API client, and each restaurant's request swaps in that restaurant's own key by overriding `X-Api-Key`. Following an SDK upgrade to API version `2026-10-21`, a captured request shows two keys.

The client's key now goes in `Authorization`, so an `X-Api-Key` override no longer replaces it. In Python, TypeScript, Go, and PHP both keys are sent. To substitute a key for one request, set that request's `Authorization` header to `Bearer ` plus the other key.

Python:

```python
extra_headers={"Authorization": f"Bearer {other_key}"}
```

TypeScript, in the request's options:

```typescript
headers: { Authorization: `Bearer ${otherKey}` }
```

Ruby sets `"authorization"` to `"Bearer #{other_key}"` in `extra_headers:`, and PHP sets `Authorization` to `"Bearer {$otherKey}"` in `extraHeaders`. Go takes a request option instead:

```go
client.Messages.New(ctx, params, option.WithAPIKey(otherKey))
```